A backend developer named Tomás built a release-checklist helper in Claude Desktop on Monday. On Tuesday he opens Claude Code and wonders whether he has to rebuild it or copy files across by hand.

He doesn't. What he built is a plugin, a bundle of files that teaches Claude how to do a particular job. Plugins that a person adds in Claude on the web or in Claude Desktop are saved to that person's account, so they follow the person to Claude Code too. Because Tomás selected Save plugin in Claude Desktop, the checklist's skills come with his account.

The rule covers plugins he adds himself. Plugins that his organization distributes work differently, and usually come from a private marketplace that an admin manages. Plugins are available on the paid plans: Pro, Max, Ultra, Team, and Enterprise.